A developer who wants a Claude Managed Agents session to reach an authenticated MCP server, such as GitHub's, has to answer two questions: which server, and with what credentials. Each answer has its own home. "Which server" is a name and URL recorded on the agent at creation, without any auth. "What credentials" is settled when the session is created, by attaching vaults, the objects that hold credentials for MCP server URLs. Go developers supply the first through `MCPServers` in `client.Beta.Agents.New` and the second through `VaultIDs` in `client.Beta.Sessions.New`.